# Two ways an Agent Skill runs code

An Agent Skill gives an agent its instructions in a file named `SKILL.md`, and those instructions can tell the agent to run shell commands. A skill author has two ways to supply those commands. The first is the one-off command, where `SKILL.md` calls an existing package directly. The second is the bundled script, a reusable executable kept in the skill's `scripts/` directory.

## One-off commands

If a published package already does the job, the skill needs no `scripts/` directory. The instructions call the package through a tool that resolves dependencies automatically at runtime. Python has `uvx` and `pipx`, npm and Node.js have `npx`, Bun has `bunx`, Deno has `deno run`, and Go has `go run`.

Such a command should name the tool's version so that it behaves the same over time:

```bash
npx eslint@9.0.0
```

## Bundled scripts

A one-off command suits a tool invoked with a few flags. Some commands grow until they are hard to get right on the first try, and at that point a tested script in `scripts/` is the more reliable choice.

Reusable logic also belongs in `scripts/`, in a self-contained form. A self-contained script declares its own dependencies inline, inside the script file. The agent can then run it with a single command, and the skill needs neither a separate manifest file nor an install step.

## Choosing between them

| Situation | Approach |
|---|---|
| An existing package does the work with a few flags | One-off command in `SKILL.md`, with the version pinned |
| The command is complex enough to be hard to get right the first time | Tested script in `scripts/` |
| The skill needs reusable logic | Self-contained script in `scripts/` with inline dependencies |